A mobile developer finds a Claude key in an old configuration file and wants to work out which entry in the organization's list it matches, whom it acts as and which workspace it belongs to.

Three fields in the example response of the Claude API's List API Keys endpoint (`GET /v1/organizations/api_keys`, a beta organization endpoint) address this:

```json
{
  "partial_key_hint": "sk-ant-api03-R2D...igAA",
  "principal": {"type": "user_actor", "user_id": "user_01WxYzAbCdEfGhJkMnPqRsTu"},
  "scope": {"type": "workspace", "workspace_id": "wrkspc_01AbCdEfGhJkLmNpQrStUvWx"}
}
```

In that example the key is shown as a `partial_key_hint`, with its opening and closing characters around an ellipsis, which she can compare against the string in her file. The `principal` has type `user_actor` and carries a `user_id`. The `scope` has type `workspace` and carries a `workspace_id`.